**Referring to a user's arguments inside a skill**

A slash command such as `/example-command my-argument` comes with arguments, and the body of the skill needs a way to refer to them. Anthropic's example-command skill, a user-invoked skill in the Claude Code example-plugin, handles this with one line of text in its `SKILL.md` body:

```markdown
The user invoked this with: $ARGUMENTS
```

The placeholder standing for what the user supplied at invocation is `$ARGUMENTS`.